Felipe's operations team wrote its own utilities for deploying, testing and generating code. They are installed on his machine, so he asks whether his coding assistant will know which one to pick up and when.

Access alone isn't enough. Anthropic's November 2025 guide to CLAUDE.md files says Claude Code inherits the user's complete environment but needs guidance on which custom tools and scripts to use. The recommendation is to document them, with usage examples, in CLAUDE.md, the configuration file that gives Claude project context.

For each tool, Felipe records its name, its basic usage pattern and when to invoke it. If the tool provides help documentation through a `--help` flag, he mentions that so Claude knows to check it. For complex tools, such as the team's deployment utility, he adds examples of the common invocations the team uses regularly.